**Gateway address requirements (Claude Tag)**

The address of a Claude Tag gateway, the service you run between Claude and your internal systems, must be a public HTTPS address with a domain name on the standard HTTPS port, for example `https://gateway.example.com`. The console rejects an address that includes a path, a port or a trailing slash, and it also rejects IP addresses, private-network names, Anthropic-owned hosts and cloud token-exchange hosts. The gateway must also be able to reach `https://identity.anthropic.com`, where it fetches Anthropic's signing keys.